**I send raw bytes with `client.post(..., body=...)` on the Anthropic client. After the move to Python SDK 1.x, which argument should carry them?**

Use `content=`. In the `anthropic` Python SDK 1.x, `body=` is always JSON-serialised on `client.get`, `client.post`, `client.put`, `client.patch` and `client.delete`, so it is no longer the place for raw `bytes`. Raw payloads go through `content=`, and so do iterators used for streaming uploads:

```python
# 0.x
client.post("/v1/example", body=b"raw payload", cast_to=httpx.Response)

# 1.x
client.post("/v1/example", content=b"raw payload", cast_to=httpx2.Response)
```

A second edit appears on that line. `cast_to` changes from `httpx.Response` to `httpx2.Response`, because 1.x moved its HTTP layer to `httpx2`, the maintained fork of `httpx`. Keep `body=` for data that you want sent as JSON.